Suppose your company has several AWS accounts sending Claude requests through Amazon Bedrock and must decide which one will carry customers who get zero data retention (ZDR). Rule out any that already serves those customers with Enterprise Frontier Safeguards, and use a different one. A related check comes before you alter a retention mode. You shouldn't change the mode on your own for an account or project that was set up for Enterprise Frontier Safeguards; put the question to your Anthropic account team first.